**Q: Help! I moved my Claude Science data folder to `~/.claude-science` in WSL, and now it opens with none of my work. Should I try moving it again?**

Leave it where it is. When the Linux version of Claude Science under Windows Subsystem for Linux (WSL) opens without your work after that move, the folder went inside `~/.claude-science` and kept its own name. Don't move it a second time; contact Claude support instead.

This situation applies to the standalone Claude Science app, which has closed. Access ended on December 16, 2026, or January 8, 2027 for Enterprise, and Claude Science is now in Claude.